**Q: I always figured `claude doctor` and `/doctor` were the same Claude Code command typed in two places. I ran the terminal one expecting an offer to fix things and only got a report.**

A: They behave differently. The terminal command is read-only:

```bash
claude doctor
```

It prints installation and settings diagnostics for Claude Code without starting a session, and it is the way to find invalid settings files from your terminal.

The slash command `/doctor`, run inside a session, is the full checkup. It also proposes fixes, and it asks before applying them. So choose `claude doctor` when you want diagnostics with no session, and choose `/doctor` when you want suggested fixes too.